**Adaptive thinking can skip the thinking block**

Adaptive thinking, on the Claude models that support it, lets Claude skip thinking on requests that it can answer directly. The Claude API response then contains no thinking block. This is the most likely cause when some responses include a block and others don't. If the requests without one needed more reasoning, raise effort. A higher level is not a promise, though: no effort level guarantees that a thinking block will appear.